One helper in a genealogy site's Go code takes the small "which instruction folder, which revision" record from a beta Messages call to Claude. After an upgrade to Go SDK 1.68.0, the type it names describes something else entirely.

The name `BetaSkill` was reassigned in the SDK releases that stopped sending `skills-2025-10-02`, which include Go 1.68.0, Python 1.2.0, and TypeScript 0.122.0. It now names the Skill resource from the Skills API. The reference to an Agent Skill inside a container, in the beta Messages types, is renamed `BetaContainerSkill`. Its fields are unchanged: `type`, `skill_id`, and `version`.

The helper should therefore switch from `BetaSkill` to `BetaContainerSkill` and leave its field handling alone. The non-beta types follow the same split, with `Skill` for the resource and `ContainerSkill` for the reference.